`@zoom/rtms` is the official SDK for receiving Zoom RTMS media such as audio, video and transcripts. According to the SDK Quickstart in the RTMS skill of the partner-built Zoom plugin for Claude, it is installed with npm together with `express`. The required runtime is Node.js 20.3.0 or later, and Node.js 24 LTS is the recommended version.

```bash
# Requires Node.js 20.3.0+ (24 LTS recommended)
npm install @zoom/rtms express
```